A container ID decides whether a Claude Messages API request that uses Agent Skills starts in a new environment. Skills, which are folders of instructions, scripts and resources, run in an isolated code execution container. When the request specifies the ID of an existing container, that container is used. When it specifies none, a fresh container is created for the request.